An organization that wants its members to use private Model Context Protocol (MCP) servers from claude.ai through a tunnel should look at its plan first. A single plan qualifies, and that is Claude Enterprise. Organizations on any other plan cannot use the feature, known as MCP tunnels in claude.ai. Even on Enterprise, Anthropic has to turn the feature on, and some compliance configurations rule it out.